# Briefing: the `litigation-legal` plugin in Claude for Legal

**What it is.** `litigation-legal` is the litigation plugin in Anthropic's Claude for Legal repository (anthropics/claude-for-legal). It works two surfaces, one for each kind of litigation team.

**In-house and portfolio work.** This side handles matter intake, portfolio status, legal holds, outside counsel status and demands.

**Firm and solo work.** For lawyers running the cases, the plugin covers chronology building, claim charts for both patent and civil matters, deposition prep, privilege log review and brief drafting.

**Court data.** The plugin reaches outside systems through connectors, which are MCP servers that give Claude access to data. Federal dockets and opinions come from CourtListener, a public service for which an API key is optional. State court dockets and motions come from Trellis, which requires a customer subscription and is listed only for this plugin.

**Matter systems.** Three more connectors need a customer subscription. Everlaw provides e-discovery productions, tagged sets and chronologies. Aurora provides clinic-style matter management and calendaring. TopCounsel provides matter routing and the outside counsel panel, and `litigation-legal` shares it with `commercial-legal` and `corporate-legal`.

**How citations are marked.** Across the Claude for Legal plugins, the marking on a citation shows where it came from. Those retrieved through a research connector carry a tag naming the source, while those produced from model knowledge alone carry the flag `[verify]`. When a team has connected no research tool at all, the reviewer note above the deliverable records that sources weren't verified.

**Standing condition.** The repository's README says every output from the plugins is a draft for attorney review, not legal advice and not a substitute for a lawyer.